**Q: How does having a forward proxy change the Docker Compose install of a Claude Enterprise MCP tunnel?**

It affects three points. First, set up the forward proxy for the tunnel before you begin the install. You can skip that if it's already done for this install, or if you're following "add a host", which copies the first host's files.

Second, watch the release. Images that you built for the forward proxy on a release different from the one you're verifying with cosign must be built again on the verified release.

Third, if your organization has an IP allowlist, an Owner adds the egress address of the deployment or of its forward proxy.